**Retrying a failed prep script without losing a fix**

A small brewery's ordering agent runs on Docker Compose. While preparing an upgrade, the developer corrects something in the new `docker-compose.yml` after a helper script fails. He is about to start the whole sequence over.

For self-hosted Claude Managed Agents, that restart would undo his correction, since extracting the archive again erases any fix to the new `docker-compose.yml`. When the failing command is `keep-names.sh` (the script that records database and volume names in `.env`) or `cp`, the retry is narrower:

1. Save any edits to the new `.env` and `compose.config.yaml`, which the preparation commands overwrite.
2. Do what the error says. Add database or volume names to the old `.env` only if the error asks for them.
3. In the same terminal, rerun only `keep-names.sh` and `cp`, from the old Compose directory.